**Q: I've worked with payroll APIs for years, and tax setup is usually the fiddly part. I believe the Check server for Claude has bulk tools for employee tax parameters. Is that so?**

It does. The Check listing in the Claude marketplace shows a matching pair for employee tax parameter settings: `bulk_get_employee_tax_param_settings` and `bulk_update_employee_tax_param_settings`. A third bulk tax tool, `bulk_update_exemptible_taxes`, is listed as well. At the company level there is `create_company_tax_elections`. Check is a US payroll infrastructure platform, and tax parameters and filings are among the things that its server lets Claude manage through the Check Payroll API.